**Q: I'm a bit nervous. Doesn't an "any source" ingress rule for Claude Tag open up all our BigQuery data?**

The rule grants no access to data. The VPC Service Controls ingress rule for the Claude Tag BigQuery connector lets requests authenticated as Claude's service account cross the perimeter, and only to reach BigQuery in the project that the rule names. Which datasets Claude can read is still decided by the dataset roles you granted, namely BigQuery Data Viewer (`roles/bigquery.dataViewer`) on specific datasets. Keep those grants narrow. They matter here because a request using any valid key for that service account passes the rule from any source.